Signature checks keep failing in a verifier written for a recruiting platform. The developer trims whitespace from the signed text and feeds the whole decoded base64 blob to the crypto library.

Both habits break verification of checkpoints, the signed statements of log size and root hash from the Access Transparency transparency log (beta, Claude Platform Compliance API).

First, the decoded value of a signature line has two parts. The leading 4 bytes are the signing key's `key_hash`, which picks the entry to use from the verifier key set at `GET /v1/compliance/transparency_log/keys`. Only the bytes after those 4 are the signature.

Second, the signed message is the note body, meaning every byte before the blank line that separates body from signatures. The body's trailing newline is included, and trimming removes it. The fix is to split off 4 bytes, look up the key, and verify against the untouched body.